At an online florist, a bot watches a bouquet-copy plugin's scan result and waits for it to change, treating any change as the owner's sign-off. The owner allowed the version in claude.ai an hour ago, and the bot is still waiting.

It will keep waiting. The version's `content_scan`, the field where the Plugins API for Claude Enterprise reports content scanning results, already read `completed` with `warn`. Allowing a version whose scan reads `warn` does not change its `content_scan`, so this request returns the same scan as before:

```
GET /v1/organizations/plugins/{plugin_id}/versions/{version}
```

Nothing in the response shows that a version was allowed. The scan is also not blocking anything, because a version at `completed` with `warn` can be served to members and can be made the served version. If the florist wants a human sign-off, the bot has to get that signal from somewhere other than `content_scan`.